**Is there one size rule for content going into a session on self-hosted Claude Managed Agents? I'd like a single error handler for "too big."**

A single handler won't work, because oversized content fails in three different ways:

| Content | What happens when it's too large |
| --- | --- |
| Long text in a custom tool result | It's cut, with no warning. |
| Documents and search results | They can end the session. |
| MCP tool result over 8 MiB | It's refused, and the model reads an error in its place. |

Handle each one at its origin. Have custom tools return only what the agent needs, keep documents and search results small enough to fit the model's context window, and keep MCP results within the 8 MiB limit.